A freelance copywriter keeps a messy notes file of AI habits picked up from colleagues, and she wants an organized model to replace it. A friend mentions "the 4D thing" from an Anthropic course but can't remember where it appears.

It is in the Claude Academy course "AI Fluency for creative work". The course's third section, "The AI Fluency Framework", teaches the lesson "The 4D Framework". It follows the section "The Creative Lenses" and comes before "The Inner Loop" (Description and Discernment) and "The Outer Loop" (Delegation and Diligence). To find it, the copywriter goes to Courses on Claude Academy, opens "AI Fluency for creative work", and selects "The 4D Framework" in the course outline.